The operations lead at a pet-boarding chain hands a Python developer a workspace ID and says that booking confirmations will be drafted through Claude Platform on AWS. The developer wants to know which class to import and where that ID goes, ideally without hard-coding it for each environment.

`AnthropicAWS` is the Anthropic Python SDK's client for Claude Platform on AWS, and it is in beta. Its extra dependencies are installed with the `aws` extra, not the `bedrock` extra that the Amazon Bedrock clients use:

```bash
pip install "anthropic[aws]"
```

The workspace ID can be supplied in two ways. Setting the `ANTHROPIC_AWS_WORKSPACE_ID` environment variable suits this developer, as each environment can then hold its own value. The alternative is the constructor's `workspace_id` argument:

```python
from anthropic import AnthropicAWS

client = AnthropicAWS(workspace_id="your-workspace-id")
```